Your bucket, Anthropic's storage, or nowhere: those are the three possible destinations for Sealed Safety Data, meaning a Claude organization's prompts, responses, and model reasoning in encrypted form. When it isn't retained at all, the arrangement is Legacy Zero Data Retention (Legacy ZDR). When it sits in Anthropic-managed storage, the organization is on the default, named Anthropic managed. When it is written to a bucket in the customer's cloud account, the option is Enterprise Frontier Safeguards (EFS), a beta form of ZDR for eligible organizations.